**I have the ID of one invitation to our organization. Can I look up just that one through the Claude API?**

Yes. The Claude API has an endpoint named Get Invite whose job is to retrieve a single organization invite when you supply its ID. You send a GET request to `/v1/organizations/invites/{invite_id}`, putting the ID you already hold in place of `{invite_id}`. The response is an `OrganizationInvite` object describing that one invite. Invite IDs look like `invite_015gWxCN9Hfg2QhZwTK7Mdeu` in the documented example. The ID is what selects the invite, so you need to have it before you make the call.